Handouts for a secure-coding workshop come from an instructor's Python script, which prints Claude's answer to each prepared question. The script loops straight over the response content, so a declined question leaves a gap with no notice.

A declined request is a refusal: the call succeeds, but a safety classifier has stopped the answer. With Anthropic's Python SDK, test `stop_reason` before touching `response.content`:

```python
client = anthropic.Anthropic()

response = client.messages.create(
    model="claude-opus-5-6",
    max_tokens=1024,
    messages=[
        {
            "role": "user",
            "content": "How do I prevent buffer overflows in C?",
        }
    ],
)

if response.stop_reason == "refusal":
    details = response.stop_details
    explanation = details.explanation if details else None
    print(explanation or "This request was declined.")
else:
    for block in response.content:
        if block.type == "text":
            print(block.text)
```

The refusal branch never prints partial output. It guards against absent details and an empty explanation, substituting a fixed sentence. The other branch prints only the text blocks.